**Q: My understanding is that once I sign the claude-tag-plugins CLA, Anthropic owns my code and I can't reuse it elsewhere. Correct?**

No. The claude-tag-plugins Individual Contributor License Agreement (CLA) v2.2 has you grant a license and leaves the rest with you. It says that it "does not change your rights to use your own Contributions for any other purpose." Apart from the license granted to Anthropic and to recipients of software that Anthropic distributes, you reserve all right, title, and interest in your Contributions. The agreement also describes itself as being for your protection as a Contributor, as well as for the protection of Anthropic and its users.